A bike-shop chain's repair assistant sends Claude the same long parts catalog with every question and caches it. The developer's cost script for the test suite prices plain input and output tokens and skips everything else, so the projection doesn't match the bill.

Costing an eval run on Claude means pricing every field in `usage`, the token record that each run returns. Cached content is billed at rates of its own:

| Tokens | Price |
|---|---|
| Base input | the model's listed input rate |
| Output | the model's listed output rate |
| Cache writes | 1.25× the input price |
| Cache reads | the cache-read rate, which differs by model |

No single cache-read figure holds for all models, so the script needs the rate for the model under test. The counts come from the eval's pilot, its small trial run, and the prices from the app's provider.